The Amazon Location Service plugin, found in the Claude plugin marketplace, offers assistance in six capability areas. The first is interactive maps built with MapLibre GL JS, and the second is places search and geocoding. Route calculation and optimization form the third area, followed by geofences and device tracking. The last two are address verification and API key management.